**Thinking blocks and accounts on Claude Opus 5.6**

Thinking blocks from Claude Opus 5.6, which contain the model's reasoning from earlier responses, work only in the account that produced them or in a linked one. The API drops them elsewhere. Claude Opus 5.5's thinking blocks aren't tied to an account. On the Claude API, an account means an organization. If you use several accounts, continue each conversation where it started.